**Claude Fable 5.2, 5.1 and 5 beside their Mythos counterparts**

Claude Fable and Claude Mythos are listed in the same three versions on Claude Models on Google Cloud (Google managed). Their Agent Platform API model IDs line up as follows:

| Version | Claude Fable | Claude Mythos |
| --- | --- | --- |
| 5.2 | `claude-fable-5-2` | `claude-mythos-5-2` |
| 5.1 | `claude-fable-5-1` | `claude-mythos-5-1` |
| 5 | `claude-fable-5` | `claude-mythos-5` |

Every Mythos entry in the table has limited availability. The Fable entries are listed without that label.